Three checks are reported in a privacy triage result: whether the team's own (house) trigger for a Privacy Impact Assessment was met, whether a GDPR mandatory trigger for a data protection impact assessment applies, marked N/A when GDPR is outside the regulatory footprint, and whether the activity conflicts with the privacy policy. Above them sit a one-sentence bottom line, the activity as understood, and a classification of PROCEED, PIA REQUIRED, DPIA MANDATORY or STOP. This layout is the Step 5 template of `/privacy-legal:use-case-triage` in Anthropic's claude-for-legal repository.